`analyze-performance` is a skill in Content Studio, TechWolf's plugin for thought leadership content on the Claude plugin marketplace. It analyzes engagement patterns across published posts in order to identify what works. The listing says to use it when asked to review performance, to find successful patterns, or to optimize future content.